**Rewriting a vague review bar**

A prompt that tells a reviewer to flag only "important" problems leaves the cutoff undefined. If Claude Sonnet 5 has to find and filter issues within the same pass, the advice is to describe the cutoff by consequences. Naming preferences and pure style fall below it; anything that could produce a failing test, wrong behavior or a misleading result stays in. Written as a concrete reporting threshold, the instruction can read:

```text
report any bugs that could cause incorrect behavior, a test failure, or a misleading result; only omit nits like pure style or naming preferences.
```